Review season is coming at a consulting firm, and a practice manager named Owen wonders whether the analysis of his team's Claude usage could help him rate each consultant and decide on promotions.

Anthropic says it is not meant for that. Smart reports in Claude Enterprise, in which Claude analyzes a sample of a team's transcripts and groups the work into workstreams with their spend, help admins understand adoption and inform investment planning. Anthropic states that they "aren’t for evaluating individual performance or making employment decisions." Owen can use a report to understand how his practice has adopted Claude and to plan investment, but ratings and promotion decisions fall outside what smart reports are for.